Elena runs the budget for a research group and keeps allowances in a spreadsheet as values like 750.00, some of them marked quarterly. Her script pipes those cells into the call that grants a member more Claude spending, and the calls come back as 400 errors. The approve endpoint for spend limit increase requests in the Claude Enterprise Admin API (public beta, Enterprise plans with usage credits enabled) validates both values.

It returns 400 when `amount` is negative, fractional, or not a valid decimal string. The field takes a non-negative integer string in minor units. It also returns 400 with "period: not yet supported" when `period` is anything other than "monthly", which is the default. Elena converts each figure to whole minor units and sends a body such as:

```json
{"amount": "75000", "period": "monthly"}
```